**`client.beta.organization.workspaces` (Anthropic Python SDK, beta)**

`client.beta.organization.workspaces` is the beta resource for an organization's workspaces. `create(**params)` sends POST /v1/organizations/workspaces. `retrieve(workspace_id)` sends GET /v1/organizations/workspaces/{workspace_id}, and `update(workspace_id, **params)` sends POST to that ID path. Each of the three returns a `BetaWorkspace`. `list(**params)` sends GET /v1/organizations/workspaces and returns `SyncPage[BetaWorkspace]`.

```python
# client: an SDK client; params: request parameters
workspaces = client.beta.organization.workspaces
workspaces.create(**params)
workspaces.retrieve(workspace_id)
workspaces.update(workspace_id, **params)
workspaces.list()
```